A penetration tester has just emailed security@anthropic.com about a flaw he found in Anthropic's Rust library for the Claude API. His manager asks what happens next and who decides when the problem gets repaired and made public.

The security policy of the Anthropic SDK for Rust, published as SECURITY.md in the anthropics/anthropic-sdk-rust repository, describes Anthropic's response in one sentence: "We will acknowledge your report and work with you on a timeline for a fix and disclosure." The tester can therefore tell his manager two things. Anthropic says it will acknowledge the report, and it says it will work with the reporter on the schedule for both the fix and the disclosure. Under the same policy, Anthropic follows coordinated disclosure and will publish a security advisory on GitHub after a fix is available.